**Q: Before I install the Apollo plugin for Claude Code, I need to set up the Apollo MCP Server myself and add it to a config file, right?**

No. The Apollo plugin for Claude Code and Cowork configures the Apollo MCP Server automatically when it is installed, which its README calls one-click integration. The Apollo MCP Server is what powers the plugin's connection to Apollo.io. You don't set up the server by hand, and there are no config files to edit. Your part comes down to two things: install the plugin, then authenticate with your Apollo account. The install instructions also ask you to restart Claude Code or Cowork afterward so that the server starts correctly.